Tasks in which the model collects context, builds a result, and then checks that result itself are the ones where Claude Fable 5 turns get especially long. A harness (the surrounding code that drives the model) that sits blocked for the whole wait deserves a second look in that situation. The design to consider for Claude Fable 5 is asynchronous checking, in which the status of a run is examined separately, for instance by a scheduled job.